When an app makes several calls to the Claude API to solve one specific problem, and the steps were settled by the developer before the user arrived, that design is called a workflow. The predetermined steps are what define it. They also separate it from an agent, where Claude is given a goal and tools and is expected to figure out for itself how to complete the goal.